"Claude refuses cleanly, asks for clarification rather than guessing, and is auditable in the way our regulated clients in banking, insurance, and telco genuinely require," said Marco Di Dio Roccazzella of JAKALA. That fit with regulated clients' safety and steerability bar was one of three deciding factors. The other two were good reasoning over long, messy client inputs and markedly more consistent behavior in multi-step workflows that call tools. Anthropic's case study does not tie these findings to one version, though it lists Claude Opus 4.6, Claude Sonnet 4.6, and Claude Haiku 4.5 in JAKALA's production agents.